To choose the label to show for a tool, a Model Context Protocol (MCP) client following the 2026-07-28 schema looks first at the top-level `title`. If that is missing, the usual rule for MCP objects would be to display `name` immediately, but tools add a step in between: the title inside the tool's `annotations` object is preferred when it exists, and `name` comes last. The resulting display name precedence for the `Tool` interface is `title`, `annotations.title`, `name`.